**Can I add a teammate to the Claude Code Telegram plugin's allowlist by their @username?**

The allowlist holds numeric Telegram user IDs, such as `412587349`, rather than usernames. Telegram usernames are optional and mutable, so a person may have none or may change theirs, while the numeric ID is permanent. The Telegram plugin for Claude Code stores the permanent identifier. Once you know your teammate's number, add or remove it directly from your assistant session:

```
/telegram:access allow 412587349
/telegram:access remove 412587349
```

The `allow` command puts the user ID on the allowlist, and `remove` takes it off again.